A worksheet students write on, or a sheet an adult fills in by hand, has to print exactly as laid out, and its placement, spacing, font size and blank space all matter, so it becomes Design pages on a Design canvas. Notes, a prep sheet or a plan an adult reads can be a Claude Doc, since exact format and style don't matter to that reader. The document's name plays no part in the choice. Claude is given this rule in `rendering/claude-artifact.md`, from the `k12-lesson-plan-creation` skill in anthropics/k12-teacher-skills.